**Pull request description: prepare tools for work that our dispatcher already claimed**

*Summary.* Our dispatcher claims work items for a self-hosted Claude Managed Agents environment (beta, header `managed-agents-2026-04-01`). The executor only has to run tool calls for one session, which is the job of the Python SDK's session tool runner, `client.beta.sessions.events.tool_runner()`. The runner takes a tool list as `tools`, and building that list is up to us. This change adds that step.

*Change.* Here `client` is the SDK client and `work` is the claimed work item:

```python
from anthropic.lib.tools.agent_toolset import (
    AgentToolContext,
    beta_agent_toolset_20260401,
)

async with AgentToolContext(
    workdir="/workspace", client=client, session_id=work.data.id
) as env:
    tools = beta_agent_toolset_20260401(env)
```

*Notes for reviewers.*

1. Both names are imported from one module, `anthropic.lib.tools.agent_toolset`.
2. `AgentToolContext` is the execution context for tool calls. It sets the working directory, sets the path policy, and can download the session's skills. With this `workdir`, skills are downloaded to `/workspace/skills/<name>/`.
3. The `session_id` argument is read from `work.data.id`.
4. The returned list holds six standard implementations: `bash`, `read`, `write`, `edit`, `glob` and `grep`. The path policy is a guardrail for the last five only and does not constrain `bash`.
5. The runner accepts `max_concurrent_calls`, the same option that `EnvironmentWorker` has (TypeScript: `maxConcurrentCalls`; Go: `MaxConcurrentCalls`). This change leaves it alone.

*For the teams on other languages.* The TypeScript SDK pairs `client.beta.sessions.events.toolRunner()` with `betaAgentToolset20260401(ctx)`. The Go SDK pairs `client.Beta.Sessions.Events.NewToolRunner()` with `agenttoolset.BetaAgentToolset20260401(env)` and names the list option `Tools`.